Tests for a bike-share support bot fake Claude's responses with `respx` and `pytest-httpx`, both of which work by patching `httpx`. The `anthropic` Python SDK 1.x sends its traffic through `httpx2`, the maintained `httpx` fork, so the team needs a way to keep those mocks in play after upgrading.

`httpx2.alias_httpx()` does this job. It goes at the top of an application entry point:

```python
import httpx2

httpx2.alias_httpx()
```

The alias is the alternative to rewriting each `httpx` import for objects that cross into or out of the SDK, and it is what covers tools that patch `httpx` for mocking or instrumentation: `respx`, `pytest-httpx`, `vcrpy`, OpenTelemetry and Sentry. Choosing between import edits and the alias is the project owner's decision. Because the bot now imports `httpx2` directly, it also declares `httpx2>=2.0` among its dependencies.